Filling out a PDF form begins with a branch in Anthropic's example Agent Skill on Claude Platform. Claude runs `python scripts/check_fillable_fields <file.pdf>`, and the outcome selects one of two instruction sets, "Fillable fields" or "Non-fillable fields". On the fillable branch the next step is `python ./extract_fields.py <input.pdf> <fields.json>`. That `./` path leads to `pdf/extract_fields.py`, as both commands are meant to be run from the directory that holds the instruction file. The instruction file that lays out this sequence is `pdf/forms.md`.